A senior lawyer supervising a whistleblower inquiry is skeptical: if an AI model reads the emails, how would anyone know it had not skipped the one that matters? The internal-investigation skill in the employment-legal plugin of Anthropic's claude-for-legal repository offers its post-batch report as its answer to this worry, which it calls "missed needles."

It points to three things. The pull criteria that decide what gets surfaced are documented. The surface ratio, how many documents were surfaced out of how many were reviewed, is visible in the report. The attorney can also review the full document log at any time. The skill adds that the statement "I have not seen any document on [topic] in the [N] documents reviewed" means something only because every reviewed document is logged, including those found to hold nothing significant.